`eager_input_streaming: true`, the Claude API tool setting that disables buffering of tool input, does not alter the types or order of stream events. A tool's input is still delivered as `content_block_start`, then N `input_json_delta` events, then `content_block_stop`. Two things do change. One is the timing, since fragments are sent as they are generated. The other is the validation guarantee that buffering provides by default.